The generalization-gap trajectory in an eval hill-climb on a Claude-powered app is read from two adjacent columns of the per-round table: train score and test score. Train covers the cases examined while iterating, and test covers the held-out cases. Followed down the rounds, the pair shows whether gains on the examined cases carry over. If the two columns diverge round over round, the final `/claude-api hillclimb` report must say so explicitly.